**When did the TypeScript Vertex SDK get global, US and EU support?**

Quick one: we're on 0.13.0 of Anthropic's Vertex package, and I figured the release with the global endpoint also brought the US multi-region endpoint and the EU region. True?

**Answer:** No, they shipped separately in the Anthropic TypeScript Vertex SDK:

- Version 0.13.0 (2025-08-05) added support for the global endpoint.
- Version 0.15.0 (2026-04-03) added support for the US multi-region endpoint.
- Version 0.16.0 (2026-04-10) added the Vertex EU region.

Your 0.13.0 install predates the last two additions. Upgrade to 0.15.0 for US multi-region, or to 0.16.0 for the EU region as well.